While tidying up in the Claude Console, an admin at a grocery-delivery company shut off the wrong entry. The meal-ideas feature of its iPhone app, which calls Claude from the device, stopped working, and he is looking for an undo button.

There is none. The entry was an App Attest app integration, the registration that lets genuine installations of an iOS or macOS app get Claude API tokens, and revoking one is permanent. Its outstanding tokens are revoked, and devices can't request new ones.

Access comes back in two steps. An admin creates a new app integration at `platform.claude.com/keys/app-integrations` with **Create app integration** and copies the new client ID (`clid_...`) from its **Overview** tab. The developers then update the app to pass that ID to `.appAttest(clientID:)` in the Claude for Foundation Models Swift package, which is in beta and requires the OS 27 betas.